`allowed-tools` is the frontmatter field in which the `/commit-push-pr` command of Anthropic's commit-commands plugin lists the tools it allows. It holds six Bash patterns, five for git and one for `gh`:

```
allowed-tools: Bash(git checkout --branch:*), Bash(git add:*), Bash(git status:*), Bash(git push:*), Bash(git commit:*), Bash(gh pr create:*)
```

Together the patterns cover branch checkout, adding files, checking status, pushing, committing and creating a pull request.